**Q: I've just been handed our company's move to unified Claude and honestly I don't know where to begin. Should I go and start changing settings?**

Hold off on settings for now, because they belong to the third stage. Claude Academy's plan for moving an Enterprise organization to unified Claude, where chat and Cowork come together in one experience, opens with a stage called "Understand the change."

That first stage has two parts. You begin by seeing what changes for your organization's members. Then you forward that information to three groups: IT, security and procurement. The stage that follows is "Review security," and only after that do you agree settings and spend and start a small pilot.